A systems administrator at a small design agency reads that Claude can now report which skills get used in Slack, and before promising anything to her manager she wants to know whether it applies to their account and who it is meant for.

Anthropic's changelog entry of October 26, 2026 lists the details for the Skills view in Claude Tag analytics. The account types are Team and Enterprise. The surface is Slack. The department it is aimed at is IT and admins. The feature is labeled beta. If the agency is on a Team or Enterprise account and uses Claude Tag in Slack, it falls within the listed account types, and her role as an administrator is the audience the entry names.